Analysts at a crop-forecasting firm use several internal Claude API tools, each logging token counts to its own file. The head of AI wants one central place to oversee them instead of merging files monthly.

Two partner platforms that accept Claude's OpenTelemetry traces describe themselves as control planes. Databricks is a unified AI control plane for observability and evaluation. Snowflake is an agentic control plane with built-in observability and governance. Either can receive traces, the step-by-step records of requests, in which each step is called a span.

API tracing fits because it covers any client, including the OpenAI SDK, and reports token usage. It is set up by adding a destination in the Claude Console or with the Admin API, needs Admin permission, and is available on the Claude API, Claude Platform on AWS and Claude Models on Google Cloud (Anthropic managed). Token counts arrive even in the default Metadata only mode.